When you want Claude to reason more or less often, or more or less deeply, under adaptive thinking on Claude Platform, prompt wording is the second step. The first step is choosing an effort level, since effort is the primary control for how readily Claude thinks. Instructions in the prompt come in only when the chosen level still yields too little or too much. Whatever level you pick, Claude can still reply without a thinking block.